**Q: My worker purges a local session ID from the queue on any `not_found_error`. Could that lose work?**

Yes. The Claude Compliance API has two local session 404s with that same type, and they need opposite handling, so your worker has to read the message text.

`Local session not found.` concerns one ID. Check it against `GET /v1/compliance/apps/sessions/local`. If it isn't listed, the transcript is not retrievable, and removing the ID is correct.

`Local sessions are not available.` concerns the endpoints themselves. When every call returns it, the list call included, hold on to all queued IDs and try again on the next scheduled run. A blanket purge during such a period would empty your whole backlog over a condition that can be temporary.